**Finance asked how much more a higher effort level would cost us on the Claude API, and how much slower it'd be. I don't want to guess. What's a fair test?**

Hold the prompt constant and change only the effort level. Send the identical prompt once at every effort level, and record two numbers for each run: the token count and the elapsed time. Put the results side by side, one row per level. The tokens speak to the cost question, and the time answers the speed question.

Anthropic's thinking examples for Claude Platform include one named "Comparing effort levels" that follows this method: one prompt, sent at each level, with tokens and time compared. Reusing the same prompt is what makes the rows comparable.